# Runbook: moving model calls from `vertex` to `foundry`

Use this procedure to repoint a self-hosted Claude Managed Agents server from Google Cloud's Agent Platform to a Foundry resource.

**1. Record the current settings.** A `vertex` server must have `inference.region`, its location in Agent Platform. It also has `inference.project_id`, the Google Cloud project for the calls, unless the Google credential names the project.

```yaml
inference:
  provider: vertex
  region: "<location>"
  project_id: "<project>"
```

**2. Change the provider.** Set `inference.provider` (`CMA_INFERENCE__PROVIDER`) to `foundry`. Don't just delete the line, because the server then uses the default, `anthropic`. The other valid values are `bedrock`, `vertex`, and `gateway`.

**3. Give the Foundry address once.** With `inference.foundry.resource`, calls go to `https://<resource>.services.ai.azure.com/anthropic`. If you reach the resource at a different address, such as a proxy, use `inference.foundry.base_url` with a URL ending in `/anthropic`. Set one of the two, never both.

**4. Rewrite the overrides.** `inference.model_id_overrides` maps a model ID to the exact ID that the provider expects. Both providers support it, but on `foundry` each target is a deployment name. `inference.model_id_prefix` plays no part, since it is `bedrock` only.

```yaml
inference:
  provider: foundry
  foundry:
    resource: "<resource>"
  model_id_overrides:
    "<model-id>": "<deployment-name>"
```

**5. Restart the servers** and confirm that they started.

**Known limit.** `inference.thinking_binding`, which sends the `thinking.block_binding` field and the `thinking-binding-controls-2026-08-01` beta so that a model keeps its reasoning, isn't available on either provider. It covers only `anthropic`, `bedrock`, and `gateway` with `format: anthropic-messages`. On `foundry`, as on `vertex`, models that omit thinking text by default lose earlier reasoning without an error.